**Three things to verify for Claude Code on Vertex**

To sort out credentials for Claude Code on Vertex, a user checks one login and two variables. The login is `gcloud auth application-default login`, which must already have been run. The variables are `ANTHROPIC_VERTEX_PROJECT_ID` and `CLOUD_ML_REGION`, and both need values. Going through this list is the recommended response when Claude Code on Vertex fails with the message "Could not load credentials".